A teammate's review comment on a setup guide for a film-subtitling pipeline reads: "We activate the `cma-server` profile, so we can drop the environment variable." The guide covers using the `ant` CLI with the studio's self-hosted Claude Managed Agents server.

The line should stay. A profile, whether passed or activated, doesn't guarantee where a request goes. When `ANTHROPIC_BASE_URL` is unset, `ant` can send a request to `api.anthropic.com` rather than the self-hosted server, and every key, secret, or other piece of data in that request goes with it. Two examples show how it happens: `ant beta:worker` commands ignore `--profile`, and after `ant auth logout` other commands stop using the active profile.

The guide therefore keeps this command, with the URL used at login, for the terminal dedicated to the server:

```bash
export ANTHROPIC_BASE_URL=https://cma.example.com
```